If a Linux host is where the tunnel stack for a Claude Enterprise MCP tunnel will run, Docker Compose is the setup built for that. A team that already deploys through Argo CD, Kustomize, `kubectl apply` or Helm follows the Helm setup instead, which serves each of those tools. Picking Kustomize or `kubectl apply` also commits you to issuing the server certificate yourself, under the "your own server certificate" option.